`query()` in Claude's Python Agent SDK takes three parameters. `prompt` is the input, given either as a `str` or as an `AsyncIterable[dict]` for streaming mode. `options` is an optional `ClaudeAgentOptions` configuration object, and passing `None` is treated as `ClaudeAgentOptions()`. `transport` is an optional custom `Transport` for communicating with the CLI process.

```python
async def query(
    *,
    prompt: str | AsyncIterable[dict[str, Any]],
    options: ClaudeAgentOptions | None = None,
    transport: Transport | None = None
) -> AsyncIterator[Message]
```